To tell where a proposed major change to the Model Context Protocol (MCP) stands, a reader checks its status label, which comes from a set of eight values. A proposal under informal review is Draft, and one ready for formal review is In-Review. Approval without a finished reference implementation is Accepted, and with one it is Final. The remaining labels are Rejected, Withdrawn, Superseded and Dormant. Together these are the statuses of a Specification Enhancement Proposal, abbreviated SEP.